`latest_version_id` on a plugin in the Claude Platform Plugins API names the version to read when you want to compare `release_notes` for the plugin. After a failed Create a plugin request, you may need to tell whether an existing plugin came from your upload. Read the version that `latest_version_id` identifies, and compare its `release_notes` with the value you sent. This comparison is added to the `created_by` check when your key's `api_key_id` is unknown or several runs share the key.